After each change to her company's event receiver, Olga's deployment script should log the resulting settings. She was about to add a separate lookup to confirm what took effect.

The update response already has it. A successful (200) call to the Claude API's Update Organization Webhook Endpoint operation, `POST /v1/organizations/webhooks/{webhook_endpoint_id}`, returns a `BetaOrganizationWebhookEndpoint` object in this shape:

```json
{
  "id": "id",
  "created_at": "2019-12-27T18:11:19.117Z",
  "description": "description",
  "disabled_reason": "disabled_reason",
  "enabled_events": ["external_key.failed"],
  "name": "name",
  "state": "disabled",
  "updated_at": "2019-12-27T18:11:19.117Z",
  "url": "url"
}
```

Olga can log `state`, `url`, `enabled_events` and `updated_at` straight from that body. The operation is in beta and requires `anthropic-beta: webhooks-2026-10-07`.